**Who ran the "How we Claude Code" session at Anthropic's developer conference, and when was it?**

Thariq Shihipar of Anthropic was the speaker for "How we Claude Code." The session was a workshop at Code w/ Claude 2026 San Francisco, Anthropic's developer conference, and it was scheduled for May 7, 2026, from 10:00AM to 10:45AM in San Francisco, USA. That made it a 45-minute morning slot. Its subject was how Anthropic's own engineers use Claude Code day to day. Anthropic offers recordings from Code w/ Claude 2026 San Francisco for replay, covering keynotes, demos, and conversations with the teams behind Claude.